The month-end exchange rate in an intercompany reconciliation should come from a file the finance team trusts. A user ensures this by placing the FX (foreign exchange) rate sheet in the working folder with the subledger exports. With the reference data provided directly, the rate is read from that sheet, and a looked-up figure is not what Claude Cowork relies on.